# FAQ: long conversations after leaving Claude Opus 4.1 for Claude Opus 5.6

**How much context is available?**
The context window on Claude Opus 5.6 holds 1M tokens, compared with 200k on Claude Opus 4.1 and Claude Opus 4.5. Requests need no beta header to get it.

**Why did input token counts go up for similar conversations?**
Two changes can contribute. Claude Opus 4.1 removes the thinking blocks of earlier turns, whereas Claude Opus 5.6 keeps that reasoning in context and counts it as input. In addition, its tokenizer can turn the same text into as much as about 35 percent more tokens than Claude Opus 4.6, 4.5 or 4.1 would.

**Which numbers in my code need another look?**
Give more headroom to `max_tokens`, to compaction triggers and to cost estimates. If you estimate tokens on the client, validate the estimate against token counting.

**Why is a compaction summary incomplete or absent?**
Compaction, a beta feature, summarizes the conversation, and the summaries from Claude Opus 5.6 run long. A tight `max_tokens` is a likely cause. For requests that can compact, use these floors:

| Effort | Minimum `max_tokens` |
|---|---|
| `xhigh` or `max` | 64,000 |
| Other levels | 16,000 |

**My exact-match tool stopped finding strings. What changed?**
String parameters from Claude Opus 5.6 preserve newlines at the start and end, unlike those from Claude Opus 4.1. Escaping of Unicode characters and forward slashes might also differ from Claude Opus 4.1 and 4.5. Parse the tool call's `input` (`Input` in the C# and Go SDKs) with a standard JSON parser, then review how the tool compares strings.